A freelance bookkeeper, Oyelaran, takes over a food truck's accounts on the first of the month and asks the owner for one list of what still needs fixing.

That list is the Action Items sheet in the close packet workbook from the month-end-prep skill, part of Anthropic's small-business plugin. It collects any open flags from the skill's checklist in five columns: Category, Date (the transaction date), Amount (in the business's currency), Vendor / Customer, and Description, which says what's wrong and what to do. Category takes one of four values: Needs Attention, for uncategorized or unreconciled items; Missing Receipt; Duplicate; or Reconciliation Flag. A propane purchase with no receipt would fall under Missing Receipt. When nothing is open, the sheet is not left blank. It shows a single row reading "No open action items — books are clean."